**Q: Since `phone:read:user` exists without a suffix, there must be a plain `phone:read:list_users` for getting the list of Zoom Phone users too, yes?**

There isn't one listed. The Zoom plugin's granular OAuth scopes reference, part of Anthropic's `knowledge-work-plugins` repository, gives only two scopes for the List phone users endpoint:

```
phone:read:list_users:admin
phone:read:list_users:master
```

No unsuffixed `phone:read:list_users` appears there. The pattern you noticed applies to getting a single user's profile, which lists `phone:read:user` along with `phone:read:user:admin` and `phone:read:user:master`, but it doesn't carry over to the listing call. Listing users sits with batch operations and user policy among the Zoom Phone Users endpoints that have only `:admin` and `:master` scopes.